**Delivering the default-branch plugin version to members right now**

Sometimes the correct version of an organization's Claude plugin already sits on the repository's default branch, yet members on claude.ai haven't received it, for example because **Sync automatically** is off. Another push isn't required, and no scheduled sync will come. On a Team or Enterprise plan, an Owner can make the plugin marketplace sync on the spot from organization settings. The action that does this is **Re-sync**.